For a fantasy role-playing game, a studio built a dialogue generator with a "wildness" slider. The slider feeds randomness settings into each request, and a shared helper attaches them no matter which model is called. Once the team tried Claude Fable 5.2 (`claude-fable-5-2`), some requests came back as 400 errors.

Those settings are the sampling parameters `temperature`, `top_p`, and `top_k`. Requests to Claude Fable 5.2 should leave out all three, because certain values of them return a 400 error.

The fix belongs in the shared helper: whenever the target model is `claude-fable-5-2`, it should build the request without `temperature`, without `top_p`, and without `top_k`. Omitting the fields is the recommended approach, and it saves the studio from hunting for values that happen to be accepted. The slider can no longer be wired to these parameters for Claude Fable 5.2.